**Discovering MCP servers from a domain name alone**

A client that knows only a domain needs a predictable place to look for Model Context Protocol (MCP) servers, one that assumes nothing about server configuration, passes through standard HTTP infrastructure such as caches, CDNs and load balancers, and is already known to web developers. The IETF `.well-known` URI pattern of RFC 8615, which OAuth 2.0 Authorization Server Metadata (RFC 8414) also relies on, meets those needs. SEP-2127, the Final MCP Server Cards proposal created on 2026-01-21, therefore lets a domain publish its AI Catalog of Server Cards at `/.well-known/ai-catalog.json`.